**What happens when two risky calls overlap**

Suppose a subagent issues a risky shell command while an earlier one is still awaiting a decision. The newcomer waits in line until the user answers the first, since the Blast Radius mod for Claude Code keeps a single command on hold at any moment. The mod's coverage has a second boundary: Bash is the one tool it monitors. File edits, and anything done through other tools, go through without a hold.